Elena spent ten minutes writing a detailed refactoring request for Claude Code, and the server failed before any answer came. She now saves every long prompt in a notes app so she can paste it back after a failure.

That workaround isn't needed for `API Error: 500 Internal server error`. Her original message is still in the conversation. She should first check status.claude.com, or the provider status page named in the message, for active incidents. After waiting a minute, she can resend by typing two words:

```text
try again
```

If the error persists and no incident is posted, the next step in Claude Code is this command:

```text
/feedback
```

It lets Anthropic investigate with her request details. The command is unavailable in some environments.